A backend developer named Tomás liked how one planning page laid out his open choices, but the decisions are now made. He wants the same format for his next build without describing it from scratch.

Kevin Martin describes a matching case in "How the Claude Code team uses Artifacts," dated December 16, 2026. An engineer on that team, facing many open design choices, had Claude put every design decision on one artifact (anything Claude makes for you, such as a document or prototype). Each decision had a description, a diagram, an example, and Claude's recommendation with supporting evidence. After the engineer submitted their picks, the artifact had done its job, but they had Claude save the format as a skill they can rerun. Martin offers this as an example of saving part of a short-lived, ephemeral artifact before discarding it. Tomás could likewise ask Claude to save his page's format as a skill.